**Walkthrough: two Claude buttons on one account settings page**

An account settings page offers two actions from Claude Platform OAuth, a Beta Service (prerelease, changeable during the beta and possibly unsuitable for production). One action links a user's Claude account, and the other starts Linked billing. Both buttons have the same design. On this page, the first sits on a pale card and uses a plain link. The second sits on a dark card, and its back-end route requires a `POST`.

First, put the Button CSS `<style>` block in the page's `<head>`. If the Content Security Policy doesn't allow inline styles, its rules go in the site's style sheet. Then place each element where its button should appear. The comments below stand for the inline Claude logo.

```html
<a class="claude-button" href="/auth/claude">
  <!-- Claude logo svg -->
  Link your Claude account
</a>

<form action="/claude/billing/link" method="post">
  <button type="submit" class="claude-button claude-button-dark">
    <!-- Claude logo svg -->
    Link your Claude organization
  </button>
</form>
```

The first element carries only `claude-button`, which produces the light version. That class sets four color variables: `--claude-button-fill`, `--claude-button-fill-hover`, `--claude-button-text` and `--claude-button-border`. The second element adds `claude-button-dark` next to it. The dark class does nothing except give those variables new values, so it supplements `claude-button` and can't stand in for it.

The second button is a `<button type="submit">` because its route needs a form submission. It takes the place of the `<a>` element, holds the logo and words in the same way, and receives the same styles, while the form's action names the route. The route redirects to `https://auth.claude.com`, so a policy with a `form-action` directive must list that address.